**Q: Suppose the best fix makes the program refuse a config file it used to accept. Does Claude still write that patch during a Claude Security config audit? My understanding is that it does, but flags it.**

That understanding is correct. The Configuration Interaction Audit, stage 3 of the attack-surface-analysis skill in the Claude Security plugin, sets the rule that fixes must not change behavior for any valid configuration. A fix that rejects a previously accepted configuration counts as a compatibility break. The audit tells Claude to write such a fix all the same and to mark it in the report as a break for the user to weigh. Its completion checklist matches: each finding needs either a fix that changes nothing for valid configurations or one marked as a compatibility break.